**`inferenceBedrock*` keys under the Mantle provider**

The `inferenceBedrock*` key names are reused by the Bedrock Mantle provider in Claude Desktop on 3P (Claude Desktop on third-party inference), but only three of them take effect: `inferenceBedrockRegion`, `inferenceBedrockBearerToken` and `inferenceBedrockBaseUrl`. Mantle, the Anthropic-native API surface of Amazon Bedrock, ignores the rest: `inferenceBedrockProfile`, the `inferenceBedrockSso*` keys, `inferenceBedrockAwsDir`, `inferenceBedrockAwsCliPath` and `inferenceBedrockServiceTier`.